To record a step's time, tokens, subagents and model, the gap inventory prompt in Anthropic's Claude Code Migration Kit has Claude append a single timestamped, tab-separated row with no `key=` prefixes, writing `unknown` for any value it lacks. The prompt's example of a valid row is:

```
3	2026-06-11T14:02Z	21	2035336	35	claude-sonnet-4-6
```

The fields match the header `step\ttimestamp\twall_clock_min\ttokens\tsubagents\tmodel`, which is written when the log doesn't yet exist. The file is `migration/cost-log.tsv`.